When an agent's narration between tool calls never reaches a reader, the user is waiting on text that serves no audience. That narration may still serve the model, though, since on long-horizon tasks it can help the agent stay on track. The sound approach for a Claude API agent is to run an eval with and without the narration and to check accuracy for each model in use, since a result on one model does not settle the question for another. The system prompt line that removes the narration is the no-commentary instruction.